**Action handlers for the computer use toolset (Python)**

An action handler is the function that performs what Claude requests through Claude Platform's computer use toolset, `computer_toolset_20260801`. It receives the `tool_use` block's `name`, which is the member tool (an individual action such as `screenshot` or `type`), along with the block's `input`. It dispatches on the name and raises an error for unknown or unimplemented members. This Python example uses a placeholder for typing.

```python
def type_text(text):
    return f"typed: {text}"


def handle_computer_action(name, tool_input):
    match name:
        case "type":
            return type_text(tool_input["text"])
    # Handle other actions as needed
    raise ValueError(f"Unknown or unimplemented member: {name}")
```

Cases for `screenshot` and `left_click` follow the same form.